**Q: What happens if I add a plugin marketplace in Claude Code and I already have one with that name from somewhere else?**

The newly added marketplace can replace the existing one. Claude Code 2.1.284 (September 28, 2026) improved `claude plugin marketplace add` to tell you when it replaces a marketplace already added under the same name from a different source. The message also says how to undo the replacement.

The notice covers this particular case: the name matches a marketplace you already added, and the new one comes from a different place. Read the command's output after adding a marketplace, and if the replacement wasn't what you intended, follow the undo instructions it gives.